Forking a whole library to add one struct field feels excessive, yet that is the plan at a company making study flashcards. Its Go service has to put an undocumented value in the JSON body of a Claude API request, and the params struct offers no place for it.

The Anthropic Go SDK has two ways to do this without a fork. The first is the request option `option.WithJSONSet()`, which takes a path in sjson syntax plus a value and is passed alongside the params:

```go
message, err := client.Messages.New(context.TODO(), params,
	option.WithJSONSet("some.json.path", map[string]string{"my": "object"}),
)
```

Here `params` is an `anthropic.MessageNewParams` value and the path is a placeholder. The second way is to call `SetExtraFields` on the params struct itself. Both affect the body. A parameter meant for the URL's query string goes through `option.WithQuery()` instead.